A website problem that blocks discovery entirely, or that says something false about the business, earns a high impact rating. One that makes a page perform worse or be understood less accurately is rated medium, and a real but non-urgent improvement is rated low. Each finding gets an effort score as well, but impact decides the ranking first. This scoring scheme comes from the audit checklist of the seo-ai-visibility skill in Anthropic's Small Business plugin.